**App Attest is not a type of API key**

App Attest is its own authentication option on Claude Platform, standing beside API keys, Workload Identity Federation, and CLI sign-in. With it, each installation of an iOS or macOS app proves through Apple's service that it is a genuine, unmodified build, and Anthropic issues the device an access token. The token is scoped to a workspace, expires after 1 hour, and can only send messages and count tokens. Apps adopt it through the Claude for Foundation Models Swift package, which is in beta, requires the OS 27 betas, and might change its APIs.